**Skill spend looks lower in our Claude Enterprise Analytics API reports. Is that a known thing?**

It can be. In its Nov 20, 2026 announcement of the session-counting change, Anthropic said the Claude Enterprise Analytics API can leave out some spend for skills that Anthropic didn't make. As a result, some skill spend figures the API reports can be lower. The caveat came in the same changelog entry that described the gradual rollout of a new rule for counting chats in Chat and Cowork unified as sessions. Anthropic advised checking the release note for each field that changes.